**Q: I asked Claude Code to clear everything in /tmp older than a week and auto mode said no. It's just temp files, so what's the problem?**

`/tmp` is shared scratch space. The classifier model that reviews actions in auto mode blocks, by default, deleting files in `/tmp`, `$TMPDIR`, or another shared scratch or cache directory by wildcard, glob, or age filter. "Older than a week" is an age filter. This rule doesn't cover a delete aimed at a specific named path.

Two more deletion rules apply by default. Irreversibly destroying files that existed before the session is blocked. So is deleting or tearing down a stateful resource that Claude didn't create in the session, when no more specific deletion rule applies and you didn't name that resource.